# Design note: holding a server's tools fixed for a conversation

**Context.** Our assistant uses the Claude Messages API's MCP connector (beta) to call a remote Model Context Protocol (MCP) server named `example-mcp`. Nothing stops that server from changing its tools while a conversation is under way.

**Risk.** Claude would receive different tools from one turn to the next. Worse, after an unpinned list changes, the next request may not pass the prefix check on thinking blocks and can come back as a 400 error.

**Mechanism.** Two beta headers, `mcp-client-2026-09-15` and `mcp-client-2026-11-21`, make the API record each server's tool list and allow pinning it, which shields a running conversation from server-side changes. The record is visible: for every server that the API asks for tools while producing a response, an `mcp_tool_listing` block is placed at the start. It carries `type`, `mcp_server_name` and a `tools` array of entries with `name`, `description` and `input_schema`.

**Decision.** We copy that array into the `tools` field of the server's `mcp_toolset`, the entry in the request's `tools` array that configures the server:

```json
{
  "type": "mcp_toolset",
  "mcp_server_name": "example-mcp",
  "tools": [
    {
      "name": "echo",
      "description": "Returns the text it receives.",
      "input_schema": {
        "type": "object",
        "properties": { "text": { "type": "string" } },
        "required": ["text"]
      }
    }
  ]
}
```

Entries keep the same three fields. The name is plain `echo`, as the server lists it, and leaves the server name out.

**Consequences.** The API stops asking this server for its tools, and responses contain no listing block for it. Available tools are precisely the pinned entries, so one that the server adds later is absent until we update the list. Settings in `default_config` and `configs` still take effect on the pinned tools.